# Worked example: two callers sharing one MCP task server

Consider a Model Context Protocol (MCP) server on protocol version `2026-06-30` that supports the Tasks extension from SEP-2663 (created 2026-04-27). Client A calls a slow tool through `tools/call` and receives a task handle with a task ID. Client B uses the same server but has no permission to access A's task. Three layers keep the two apart.

**B cannot browse for the task.** The extension defines no `tasks/list`, so the server has no listing through which A's task could slip out by accident. SEP-2663 counts this as an improvement on the `2025-11-25` tasks specification, where poor scoping of a list could disclose unrelated task IDs. The matching capability is gone as well. `tasks.list`, `tasks.cancel` and `tasks.requests.*` are outside the extension, so a server that once advertised them MUST declare `io.modelcontextprotocol/tasks` instead and MUST NOT advertise the legacy set under any version that includes the extension.

**B cannot guess the ID.** The server MAY let a task ID act as a bearer token for stored state, meaning that holding the ID serves as a credential. Servers MUST give IDs enough entropy to defeat enumeration and guessing by third parties.

**B gains nothing from obtaining the ID.** Suppose B somehow learns it and sends `tasks/get` or `tasks/cancel`. The server MUST authenticate and authorize each task-related request to ensure the client has permission for that task, and B does not have it. A's own polls go through the same check every time.

SEP-2663 has Final status and is preserved as a historical record, so consult the current MCP specification for authoritative requirements.